An organization webhook endpoint, on Claude Platform, is a URL that you register so that Anthropic can send it events about your organization. One example of such an event is an encryption key that stops working. Endpoints are managed through the Admin API, under the path `/v1/organizations/webhooks`, and for some event types they can also be managed in the Claude Console. Organization webhooks are in beta on the Claude API, and their beta header is `webhooks-2026-10-07`.